# Code review: inline tool changes with BetaToolRunner in TypeScript

A pull request used the Anthropic TypeScript SDK's beta tool runner to swap tools during a run. The helper names `readFileTool`, `queryDatabaseTool`, `rawLookupDefinition` and `needsSwap` belong to the application.

```ts
const runner = anthropic.beta.messages.toolRunner({
  model: 'claude-sonnet-5-6',
  max_tokens: 1000,
  messages: [{ role: 'user', content: 'How many orders shipped late last week?' }],
  tools: [readFileTool, queryDatabaseTool],
});

for await (const message of runner) {
  if (needsSwap(message)) {
    runner.addTools(rawLookupDefinition);
    runner.removeTools('query_database');
  }
}
```

**Missing beta.** `addTools()` and `removeTools()` rely on the `inline-tools-2026-09-15` beta, and the runner will not supply it. Add `betas: ['inline-tools-2026-09-15']` to the `toolRunner()` parameters. Calling the methods inside the `for await` loop is correct.

**Raw client tool.** `rawLookupDefinition` has no `run` function. The runner forwards a raw definition as given and never executes it, and it also stops running any tool that shares the name. A call to this client tool would get a "not found" error result, just as it would if the raw definition sat in `tools`. Raw definitions suit server tools that the API runs, like `{ type: 'web_search_20250305', name: 'web_search' }`. Make this one runnable.

**Removal timing.** Passing the name `'query_database'` is valid, as is passing the tool object. Removal takes effect at once: if the current message already contains a call to the tool, that call is answered with a "not found" error and the tool does not run. Calls already in progress complete normally. For a server tool, removal would merely inform the model.

**Mixed mechanisms.** Another file in the change appends a `tool_removal` block for `query_database` by hand. Delete either that block or the `removeTools()` call, since a given tool should be handled by only one of the two approaches.